Once the desktop actions of a turn have been carried out, Claude needs to learn what happened to each of them before the conversation moves on. With the computer use toolset (`computer_toolset_20260801`) in the Messages API, the outcomes travel in one new message with the `user` role rather than being spread over several. A turn with a click and a screenshot gets two entries in that message, one for each `tool_use` block. These entries are `tool_result` blocks, and `tool_use_id` is the field that matches each to its call.